`probe: true` marks a fixture as an adversarial edge case in Verifiable React, the todo sample in anthropics/cwc-workshops. A fixture is a named, reproducible render configuration for a unit, and a unit is a registered component or feature. The sample holds that a unit with zero probe fixtures has only replayed the happy path. For that reason `matrix.test.ts` requires every unit to have at least one probe fixture.